To try the **Continue with Claude** dialog box (beta) as an account other than your Claude Console login, you need a link to the connector's test page, which **Copy test link** in the connector row's menu supplies. Testing as the Console account itself needs only a click on **Test sign-in**. Either way, the row sits under **Connectors** on the **Settings** tab of the live server's OAuth app rather than the test app, and your changes should already be deployed to the listing's authorization server.